The audience, time and replay checks on a Claude Managed Agents workload authorization grant (a short-lived agent JWT, beta, by request) read these claims:

```json
{
  "aud": ["https://auth.example.com"],
  "iat": 1796745600,
  "nbf": 1796745585,
  "exp": 1796745645,
  "jti": "K7QZ3M2XVBN4WJ5RT6YHCD2PLE"
}
```

`aud` must be exactly your authorization server's issuer, as a string or as an array's only item. The current time must fall between `nbf` and `exp`. If you also check `iat`, the signing time, allow a few seconds of clock skew. Refuse a `jti` that you've already accepted.